**A coworker mentioned the morning briefing from Anthropic's Cowork marketing webinar. I assume you have to sit down and kick it off by hand each morning, right?**

No, it runs on a schedule. In the on-demand webinar "How Anthropic's marketing team uses Claude Cowork," the morning briefing is a scheduled Claude Cowork workflow that pulls from Slack, Gmail, and your ad platforms overnight. Because the gathering happens during the night, the day's priorities are already waiting when you sit down to work. The briefing is one of three weekly Cowork workflows that Austin Lau of Anthropic's growth team demos in the session.